Suppose a developer has a Python sample for a Claude API feature and needs the same thing in C#. Converting the Python code line by line is not the recommended route to correct syntax. The better move is to fetch a runnable program written for the target language, which here means opening `https://github.com/anthropics/anthropic-sdk-csharp`. For any language with an Anthropic SDK, those programs live in the `examples/` directory of that SDK's own repository.